Failures from a podcast-chaptering job get forwarded to the team chat, and the forwarding step uses a regular expression to dig one sentence out of the Claude API's error response. It breaks often.

The Anthropic CLI (`ant`) can shape errors directly. `--format-error` does for an error response what `--format` does for a successful one, and `--transform-error` mirrors `--transform`, applying a GJSON path (a JSON field selector) to the error.

```sh
ant messages create --model claude-opus-5-6 --max-tokens 1024 \
  --message '{role: user, content: "Hello"}' \
  --transform-error "$ERROR_PATH" -r
```

Here `ERROR_PATH` is the GJSON path to the error field the team wants. With `ant` 2.7.0 or later, `-r` (`--raw-output`) also strips the quotes from a string selected by `--transform-error`, so the runner's version is worth checking before relying on that.